**Q: My wrapper on a Claude Code self-hosted runner passes `--system-prompt "..."`, which I thought replaced the server's prompt entirely. Sessions behave as if both prompts are there. Why?**

Both are there. The Claude Code 2.1.345 release notes (December 10, 2026) recorded a breaking self-hosted runner change made in 2.1.283: text that a wrapper passes with `--system-prompt` or `--append-system-prompt` adds to the server's prompt. Inline text no longer swaps it out, even with `--system-prompt`. To replace the server's prompt, use the flag's `-file` form in your wrapper instead of inline text. If adding to the server's prompt is what you want, the plain flags already do that.